Twelve messages were flagged together at a fiction-writing app, and the moderator wants to record a separate judgment on just three. The serializer, meanwhile, emits `null` for any list left unset.

The response file in Enterprise Frontier Safeguards (beta), which answers a Safety Case (Anthropic's request to investigate messages), has an optional `verdicts` list for judging messages one by one. It doesn't have to cover every message, so three entries are fine. Each entry has an `item_id` (the message ID), a `determination`, and, with `violation`, an optional `policy_category`:

```json
"verdicts": [
  {
    "item_id": "msg_01XFDUDYJgAACzvnptvVoYEL",
    "determination": "no_violation"
  }
]
```

Every `item_id` must be in the Safety Case, and none can appear twice. The serializer needs a fix, because `verdicts` is never `null`. Omit the field when there are no per-message judgments.